Customers with usage tier 1–4 rate limits gained extra Claude API capacity twice in July 2025 without doing anything, since both changes took effect on their accounts right away. The extra capacity came from rate limit increases for two models. Claude Opus 4 received its increase on July 24, 2025, one week after Claude Sonnet 4 received one on July 17, 2025.